`key_profile_mismatch` is an error that can appear when a platform offering Enterprise Frontier Safeguards (EFS) attaches a customer's key. The field to inspect is the external key's `user_profile_id`, which is named `userProfileId` in Java, `userProfileID` in PHP, and `UserProfileID` in C# and Go. If that value is wrong or missing, and no workspace uses the key, the platform can delete the external key and add the customer's key again.